**Q: I signed in to a different Claude Console organization in Claude Desktop and my old sessions vanished. Were they deleted? Would setting `deploymentOrganizationUuid` bring them back?**

The earlier sessions weren't deleted. Unless the `deploymentOrganizationUuid` key is set, Claude Desktop stores sessions and other local data under the organization of the sign-in. After you sign in to another organization, the earlier data can stop appearing in the app.

Setting `deploymentOrganizationUuid` at that point has the same effect: earlier data can stop appearing, and the sessions aren't deleted in that case either. Administrators should keep this in mind before asking a user to sign in again with an organization that `forceLoginOrgUUID` lists.